A lawyer working alone, or in a small firm with no hierarchy, has no approval chain to describe. For that user, escalation is treated as "consult" and not "route for approval," and setup asks when they bring in a colleague or outside counsel for a second opinion. Questions about the escalation chain are dropped or reworded. The resulting practice profile, the plugin's configuration file, has its `## Governance team and escalation` section written around triggers for consultation. These are instructions to Claude in the `cold-start-interview` skill of Anthropic's ai-governance-legal plugin.